**Interview questions on the cost of a long Claude computer use loop, with model answers**

*Why does an agent using the computer use tool get more expensive as it runs?*

The screenshots it returns stay in the conversation, and each is worth about 1,000–1,800 input tokens. The history also moves toward the Claude API's limits on image count and request size, so it has to be shortened before it gets there.

*Would tool result clearing solve that?*

It solves the token side and does so without invalidating thinking. It does nothing for the two limits, because cleared screenshots continue to count toward them.

*Where do the prompt caching breakpoints go?*

A request can have four `cache_control` breakpoints. One sits after the system prompt and tool definitions. Up to three go on the most recent turns, each on the last `tool_result` block of its turn, and they move forward every turn.

*Claude sends three actions in one turn, which is called a batch action. Should each result get a breakpoint?*

No. Multiple breakpoints inside a batch action work as a single one, but every one of them is counted toward the four. Three marks there would leave none for other recent turns.

*An agent on a model without preserved thinking deletes its oldest screenshot every turn. What is wrong with that?*

Each deletion invalidates the cache, so the cache is invalidated on every turn. Screenshots should be removed several at a time. Keeping the last three and pruning once every 25 turns is a reasonable default. On a model with preserved thinking the better answer is on-demand compaction (beta), since pruning invalidates later thinking.